Text that explains a tool and its parameters to Claude lives on the input class itself when a Java program uses the Claude API SDK's tool runner (beta), the helper that executes tool calls automatically. The sentence about the whole tool sits above the class declaration, and a short phrase about each parameter sits above the matching public field. Both come from Jackson annotations: `@JsonClassDescription` at the class level and `@JsonPropertyDescription` at the field level.

```java
@JsonClassDescription("Get the current weather in a given location")
static class GetWeather {
    @JsonPropertyDescription("The city and state, e.g. San Francisco, CA")
    public String location;

    @JsonPropertyDescription("Temperature unit, either 'celsius' or 'fahrenheit'")
    public String unit;
}
```